A change request to Claude can erase the data entered in a Claude-made iOS Home Screen widget, such as counts, streaks, and lists. This happens when the change adds a site or more access. It also happens when the change removes a connected app, the person's location, Claude, or content that comes from a scheduled task or a chat. Widgets made with Claude for iPhone and iPad are in beta on the Pro, Max, and Ultra plans.